**How would Claude handle the prompts that an OpenAI app already sends?**

Developers can answer that question without porting their application first. After a handful of edits, code written for an OpenAI SDK can send its requests to Anthropic models, which makes side-by-side capability comparisons quick to set up. The trade-off is scope: this route serves evaluation, and most use cases should not count on it in production or over the long run. The feature that provides it is the OpenAI SDK compatibility layer, which has stable status on the Claude API.